How can a Ruby model explain what a field is for? A schema for Claude's structured outputs (responses that match a JSON schema) becomes more informative when its fields carry descriptions, and the Claude Ruby SDK accepts that text in the field declaration itself:

```ruby
class Landmark < Anthropic::BaseModel
  required :name, String
  optional :note, String, doc: "what makes this place worth a visit?"
end
```

Without the extra text, the declaration of `note` gives only a name and a type. The keyword that supplies the description is `doc:`.